A novelist named Odette works from a cabin where text messages often fail to arrive, and she has decided she no longer wants to wait for a code when signing in to Claude. She worries that removing the requirement will log her out.

It won't. What she wants to disable is two-step verification by text message, and she does so at claude.ai in a web browser. Under Settings > Account, in the Two-step verification section, she clicks "Turn off" beside Turn off two-step verification. A dialog appears, and she clicks "Turn off" there to confirm. Claude then shows "Two-step verification is off," and she remains signed in.

The setting can be changed only shortly after a sign-in. If Odette is asked to sign in again first, she will need a texted code, so she shouldn't log out while unable to receive texts.